**Q: If we're paying for Claude Fable 5.2, shouldn't we just run everything at `max` effort?**

That isn't the recommended setup. Effort controls how deeply Claude Fable 5.2 thinks, and most of its gain in capability is already there at the API default, `high`. Move up to `xhigh` selectively: use it for the hardest long-running coding and agentic work you have, and only where your measurements show a gain. Keep `max` for two purposes. One is finding out the model's ceiling, and the other is the rare task for which neither time nor token use matters. A general workload should start at `high`.